**Claude Design**

Claude Design creates visuals, mockups, prototypes, and one-pagers meant for sharing with others. You can ask for one inside a unified Claude conversation, the experience in which chat and Claude Cowork are combined. After Claude produces the design, you can edit it yourself or tell Claude what to change, and then share it by link or export it. Unified Claude is offered on Pro, Max, and Ultra plans, and on Team and Enterprise plans where **Chat and Cowork unified** is turned on.